**`oidc.allowed_groups` (Claude apps gateway)**

`allowed_groups`, an optional field of the `oidc` block in `gateway.yaml`, restricts Claude apps gateway sign-in to members of the identity provider (IdP) groups it lists. It works only if the IdP emits groups. Names are matched exactly and case-sensitively, so `Engineering` and `engineering` are different entries. To admit the members of a nested group, either add that nested group to the list or configure the IdP to emit flattened membership.

```yaml
oidc:
  allowed_groups: [engineering, platform-team]
```